A procurement tool reads vendor spec sheets through an agent on Claude Managed Agents (beta header `managed-agents-2026-04-01`). The developer listed `links.example.com` in `allowed_domains` on the `web_fetch` entry of the agent toolset, yet a link on that host fails. In a browser, the link forwards to `files.example.net`.

Fetching involves more than one check. When an organization sets allowed or blocked domains for web fetch on the Capabilities page of the Claude Console, a URL has to pass that list and also the agent's per-tool lists. Any URL reached through a redirect faces the same test. If any of the lists excludes a URL, the `web_fetch` call returns an error result to the agent.

So the developer checks two hosts against two sets of rules. Here `files.example.net` needs adding to the agent's `allowed_domains`, and the organization's list must permit both hosts.